Filtering audit activity across both Claude Enterprise and a Claude API organization from one feed is possible when the two share a parent organization. The step involved is adding the Claude API organization to the same parent organization used for Claude Enterprise. According to Anthropic's March 30, 2026 announcement, this route is open to organizations whose Claude Enterprise setup already makes use of the Compliance API.